`execution_identity`, the required IAM role argument of the Anthropic Terraform provider's `anthropic_beta_bedrock_agent` resource, determines who is able to create the agent. Only a caller that signs in as an IAM role can send a role. Because the argument cannot be left out, creating a Claude Managed Agents agent on Amazon Bedrock through this resource is possible only for a caller signed in that way.